**Q: Are there real plugin skills worth studying as models?**

The skill-development skill in Anthropic's plugin-dev plugin for Claude Code points to three skills in that plugin. It says each demonstrates strong triggering and progressive disclosure (a lean SKILL.md, with detail loaded as needed).

- **hook-development**: triggers such as "create a hook" and "add a PreToolUse hook", a 1,651-word SKILL.md, 3 references/ files, 3 examples/ of working hooks and 3 scripts/ utilities.
- **agent-development**: triggers such as "create an agent" and "agent frontmatter", a 1,438-word SKILL.md, references that include the AI generation prompt from Claude Code, and complete agent examples.
- **plugin-settings**: triggers "plugin settings", ".local.md files" and "YAML frontmatter", references showing real implementations (multi-agent-swarm, ralph-loop), and working parsing scripts.